**I planned to add the wait tool only once a job goes async, and drop it when everything finishes. Any problem with that?**

Both halves cause trouble. In the Claude API, on models that support async tools, the wait tool (`wait_20261101`, which lets Claude wait for a slow tool's result) belongs in `tools` from the conversation's first request, and on each later request that sends `tools`. Introducing it midway changes `tools`, and that change affects prompt caching and preserved thinking.

Removing it isn't an option either. If `messages` holds a running result (a `tool_result` with `"status": "running"`) or a late result (one sent afterward for an earlier call), the request must have a wait tool entry. That requirement stays in force after all the calls have ended.